Eleni is designing an agent that works through a long code migration and drafts the accompanying project reports. She needs the exact string that selects an Opus model.

That string goes in the `model` body parameter of the Claude Messages API, which names the model that will complete the prompt. Two Opus values, `claude-opus-5-6` and `claude-opus-5-5`, are described as powerful intelligence for coding, knowledge work and long-running agents. Four others, `claude-opus-5`, `claude-opus-4-8`, `claude-opus-4-7` and `claude-opus-4-6`, are described as powerful intelligence for long-running agents and coding. Because her job mixes code with report writing, the first description matches it more closely, and she sends this body to `POST /v1/messages`:

```json
{
  "model": "claude-opus-5-6",
  "max_tokens": 1024,
  "messages": [{"role": "user", "content": "Plan the first migration step."}]
}
```